**What to keep after a region retires a bucket**

After a region retires a storage bucket used for Claude on Google Cloud's Agent Platform, the customer still has to leave two things unchanged for a period: the bucket itself and Anthropic's access to it. The reference state is the one they were in when the bucket passed verification, and the period runs until `expires_at`. In the beta Google-managed data controls of the Claude API, such a bucket is described by `BetaGoogleManagedRetiredBucket`.